Someone who proofreads documents at a research shop keeps a list of faults she has sent back in generated Word files: tables with black backgrounds, stray lines under headings, mixed bullets and pages with nothing at the bottom. The tear-sheet skill in the S&P Global plugin (GitHub repository anthropics/financial-services) has a fixed set of docx-js component functions meant to eliminate such faults, each by enforcing one rule.

Black-background tables are prevented by using `ShadingType.CLEAR` everywhere. Separate horizontal-rule paragraphs under section headers give way to `border.bottom` on the heading paragraph itself. The key-value table in the header is kept free of borders with `borders: none`. Bullets use only the `•` character, and a footer function provides the exact footer structure so that it isn't missing.

```javascript
border: {
  bottom: { style: BorderStyle.SINGLE, size: 1, color: COLORS.TABLE_BORDER },
},
```